**Q: Our plugin marketplace lives on Bitbucket Data Center, and another team's sits behind a GitLab deploy token. Last I tried, Claude Desktop couldn't authenticate to either. Still true?**

Not on third-party (3P) deployments running Claude Desktop v1.37937.0 or later. That release, dated 2026-08-25, added support for plugin marketplace credential helpers that return a username or `authtype=Bearer`. A credential helper is what supplies the app with the credentials for a marketplace. Accepting those two kinds of output made it possible for marketplaces hosted on Bitbucket Data Center, and for those behind GitLab deploy tokens, to authenticate. If your earlier attempt was on an older version, retry after updating.